A cursor-driven request to the Compliance API Activity Feed is a GET to `/v1/compliance/activities` that carries a `before_id` query parameter. Its value is the `first_id` returned by a previous response. In this cURL example, the `x-api-key` header holds a Compliance Access Key, `anthropic-version` is `2026-10-21`, and `limit` asks for 5,000 activities per page.

```bash
curl --fail-with-body -sS -G \
  "https://api.anthropic.com/v1/compliance/activities" \
  -H "x-api-key: $ANTHROPIC_COMPLIANCE_ACCESS_KEY" \
  -H "anthropic-version: 2026-10-21" \
  --data-urlencode "limit=5000" \
  --data-urlencode "before_id=activity_01DeFgHjKmNpQrStUvWxYzAb"
```